A developer at an architecture firm is building a review tool that lists the firm's Claude add-ons, pulls down their files for a colleague to read, and checks a Git repository of add-ons before anyone connects it. The tool has no reason to change anything.

One scope on an Enterprise Admin API key covers all three jobs in the Plugins API for Claude Enterprise organizations: `read:plugins`. It grants every `GET` endpoint, including the archive download at `GET /v1/organizations/plugins/{plugin_id}/versions/{version}/content`. It also grants marketplace validation, which checks the content of a marketplace (a container of plugins) before connection. Validation is included even though its endpoints use `POST`: `/v1/organizations/plugin_marketplaces/validate_repository` and `/v1/organizations/plugin_marketplaces/validate_archive`.

The firm's primary owner creates the key on the API settings page in claude.ai and selects `read:plugins`.